"Contract Reviewer" is a sample Claude Managed Agents (beta) agent, created with the Python SDK (1.13.0 or later), that can start workflow runs: background executions of a program that runs many agents in phases. Its `multiagent` argument enables dynamic workflows and lists no roster of delegates and no advisor, because workflows need neither. Amazon Bedrock does not accept this `multiagent` type.

```python
agent = client.beta.agents.create(
    name="Contract Reviewer",
    model="claude-opus-5-6",
    system="You review contracts. When you're asked to review more than a few contracts, start a workflow run that reads them in parallel and combines the findings. Review one or two contracts yourself, without a run.",
    tools=[{"type": "agent_toolset_20260401",
            "default_config": {"permission_policy": {"type": "auto"}},
            "configs": [{"name": n, "enabled": False} for n in ("web_fetch", "web_search")]}],
    multiagent={"type": "multiagent_20261001", "workflows": {"type": "enabled"}},
)
```